**Q: I assumed the budget number is the field crm-autopilot treats as most useful in a sales call. Is that so?**

No. The guide to standing mode, the scheduled sweep of the crm-autopilot skill in Anthropic's small-business plugin, singles out the objection, meaning what the customer pushed back on, as "often the most useful field" in a call transcript. Budget signals are extracted too, but they don't get that label. The guide also draws attention to people who are named in the conversation without being on the call, saying that such a person is usually a decision-maker. In its sample call summary, the customer Dana says she will loop in Priya, a facilities director who wasn't on the call, before they decide.